**Getting Claude to send 14 for 2 p.m.**

For Claude to send 14 when a person says 2 p.m., something has to tell it that the tool counts hours from 0 to 23. The type can't, since an integer type fits both 2 and 14, and wording that echoes the name, like "The hour.", can't either. What settles it is an input description on the MCP tool that names the range and shows a worked case: "Start hour on a 24-hour clock (2 p.m. is 14)."